**How does MagicSchool describe its fit with Anthropic?**

The description comes from Keanon O'Keefe, Senior Product Manager for AI Trust, Safety, and Quality at MagicSchool, the K-12 AI platform that uses Claude for its student-facing experiences. In a Q&A with Anthropic about the company's student safety moderation layer, he said: "MagicSchool and Anthropic share similar values and methodologies with advancing AI and its impact on people." He followed that with a statement of MagicSchool's own priority, which is to create healthy and safe AI interactions that drive meaningful value. The comparison of values is O'Keefe's characterization, given as a customer of Anthropic.